When you no longer want a Cowork plugin, first check whether it carries the label **This plugin is required by your organization**. If it does, you can't get rid of it. For a plugin that you installed yourself and that lacks the label, go to **Customize > Plugins**, open the plugin, and select **Remove**.